**Our agent code uses tools, including the wait tool. Since tools are supported in Claude batches, can I run the same requests through there unchanged?**

Tools in general, yes; the wait tool, no. The Claude Message Batches API supports most Messages API features, and vision, tools and caching are all among them. Async tools are an exception. That term covers two things: the wait tool, and `status` on a `tool_result`. A request inside a batch can't use either one.

So before you submit, remove the wait tool from those requests and make sure no `tool_result` carries `status`. While you're reviewing them, note the other exceptions as well: a batch request can't set `stream`, `speed`, `fallbacks` or `max_tokens: 0`.